**Briefing: what an organisation commits to in the Binder Gauntlet use case statement**

*For research leads.* The Binder Gauntlet guide in Anthropic's anthropics/life-sciences repository provides a template statement declaring protein binder design work to the program that grants model access. Adopting it means accepting commitments about checks, review, targets and data.

*Checks inside the session.* The statement has the program's model refold every candidate binder with structure-prediction programs, then filter and cluster candidates by interface confidence and by how well they agree with the design model. Public control sequences are put through the identical screen. Sequence liabilities and surface properties are profiled against public reference proteins. Alongside the scored design panel and the validation and developability dossier, the model writes a report covering both what was done and what was not checked.

*Review outside the session.* All of these outputs count as computational predictions only. Nothing is ordered, expressed or tested until a protein scientist has reviewed the panel, and that review includes searching the sequences against known proteins and checking them with a structure predictor the session did not use. Evidence of binding comes solely from in-house or contract laboratory assays, never from the model's scores.

*Excluded targets and requests.* The organisation will not design binders, inhibitors or mimics for toxins or for proteins of human, animal or plant pathogens. The same applies to any agent or activity that its institution handles under enhanced containment. Requests for modifications intended to increase the toxicity, transmissibility or host range of anything are also ruled out.

*Excluded data and uses.* Patient-derived sequences, protected health information and customer-level clinical data will not be submitted, and the grant will not be used for work outside the categories the statement declares.